A form-filling desktop agent runs on Claude Haiku 4.5 with thinking on and consults a stronger model. Transcript reuse is enabled for that model, yet it keeps missing, and the team never configured any history trimming.

The cause can be a default. With the advisor tool (beta) on the Messages API, a `clear_thinking` `keep` value other than `"all"` shifts the advisor's quoted transcript and causes advisor-side cache misses. When thinking is on without explicit `clear_thinking` configuration, some models default to `keep: {type: "thinking_turns", value: 1}`. These are Opus models before Claude Opus 4.5, Sonnet models before Claude Sonnet 4.6, and Haiku models through Claude Haiku 4.5.

Claude Opus 4.5 and later Opus models, Claude Sonnet 4.6 and later Sonnet models, Claude Haiku 5.5, and Claude Fable and Claude Mythos models keep all turns by default. On Claude Haiku 4.5, the team should set `keep: "all"`.